For Claude Managed Agents (beta) sessions and scheduled runs, `user.define_outcome` (the event that sets a rubric-graded goal) goes with producing an artifact such as a report, a dataset or a PR. The outcome stays even when the agent goes on to email or post that artifact. Work that consists of changing records in outside systems, like filing, escalating or closing tickets, begins with `user.message` instead. In a run that does both kinds of work, the artifact decides, so an outcome is used.